**Writing a runbook for our Azure-hosted Microsoft Foundry deployment. Which Claude models should its refusal chapter name?**

Name five. Microsoft Foundry (hosted on Azure) lists classifier refusals in the Messages API, with the status Available, for these models:

- Opus: Claude Opus 5.5 and Claude Opus 5
- Sonnet: Claude Sonnet 5.6 and Claude Sonnet 5.5
- Haiku: Claude Haiku 5.5

No other platform has a list this short. A classifier refusal occurs when a safety classifier, a check that runs on requests and responses, declines a request. Tell your on-call engineers that the HTTP status is still 200 and that `stop_reason` is `refusal`, so error rates don't include these responses. The five-model list applies to Azure hosting only, and Microsoft Foundry (hosted on Anthropic) has a longer one.